**My organization** is the value of **Case review by** that shows Anthropic Human Review is off for an Enterprise Frontier Safeguards (EFS, in beta) workspace. The field appears in the workspace's side panel on the Workspaces page of the Claude Console. Turning Anthropic Human Review off can take up to 2 hours. If you made the change through the Admin API and the field doesn't read **My organization**, contact your Anthropic account team before you send real traffic.